# Executor Output and Grader Output in skill-creator, Compared

Two agents in Anthropic's skill-creator plugin (repository anthropics/claude-plugins-official) each leave a JSON file for a run. The executor agent outputs `metrics.json` at `<run-dir>/outputs/metrics.json`. The grader agent outputs `grading.json`.

The executor's file describes what happened during execution:

```json
{
  "tool_calls": {
    "Read": 5,
    "Write": 2,
    "Bash": 8,
    "Edit": 1,
    "Glob": 2,
    "Grep": 0
  },
  "total_tool_calls": 18,
  "total_steps": 6,
  "files_created": ["filled_form.pdf", "field_values.json"],
  "errors_encountered": 0,
  "output_chars": 12450,
  "transcript_chars": 3200
}
```

`tool_calls` counts calls per tool type, and `total_tool_calls` sums them, giving 18 here. `total_steps` is the number of major execution steps, `files_created` lists the output files and `errors_encountered` counts errors during execution. Two size measures close the file: `output_chars` is the total character count of the output files, whereas `transcript_chars` is the character count of the transcript.

The grader's file holds judgments, but part of its content traces back to the executor or to other files:

| Field in `grading.json` | Content and origin |
|---|---|
| `execution_metrics` | Tool usage and output size, from the executor's `metrics.json` |
| `timing` | Wall clock timing from `timing.json`: `executor_duration_seconds`, `grader_duration_seconds`, `total_duration_seconds` |
| `user_notes_summary` | Issues flagged by the executor, sorted into `uncertainties`, `needs_review` and `workarounds` |
| `claims` | Claims extracted from the output and verified |

An entry in `claims` has four fields: `claim`, `type` (for example "factual"), `verified` and `evidence`. Nothing of that kind appears in the `metrics.json` schema.